A construction firm's tool scans 150 subcontractor bids for missing safety line items. It finishes fast and touches every bid, yet an estimator later spots an omission in a bid that was marked clean. Only flagged bids had been looked at twice.

In a Claude Managed Agents (beta) workflow run, a job the agent spreads across many agents, reading in parallel and combining results gives speed and coverage. Reviewing every item is what raises quality. When a miss is costly, because accuracy or completeness is stressed or the job is a review, an audit or research, the system prompt can ask for a full second look:

```text
In a run, use one agent per bid. Then have a second agent review every bid, not only the flagged ones, and look for what the first one missed. Anything that fails review is redone and reviewed again.
```

The cost is about one more agent per item.